A retailer is planning a product-catalog agent whose tools will run on the retailer's own machines. One team accesses Claude through AWS, another through Google Cloud, and the architect must know whether both can build it the same way.

Self-hosted Claude Managed Agents is available in beta, with the header `managed-agents-2026-04-01`, on three platforms: the Claude API, Claude Platform on AWS, and Claude Models on Google Cloud (Anthropic managed). Both teams are covered, with one difference to plan for. On Claude Models on Google Cloud (Anthropic managed), you write your own worker, the process that claims work items and handles sessions, and that worker calls the Environments Work endpoints. The architect should therefore include worker development in the Google Cloud team's schedule, and treat the feature as beta on all three platforms.